**When the native binary exists but will not start (Claude Agent SDK, TypeScript)**

A spawn failure on a native binary that is present is likely a libc mismatch: a binary built for musl on a host that uses glibc. Release 0.3.178 of the Claude Agent SDK for TypeScript made these failures state that likely explanation. The message presents the mismatch as probable, not certain, and it points the developer to `options.pathToClaudeCodeExecutable`.